A build engineer at a small team is adding a plugin check to her marketplace repository's CI. A colleague suggests pointing the workflow at the main branch so that fixes arrive automatically, and she wonders whether that is acceptable.

It is not. The check is validate-plugins, a composite GitHub Action in anthropics/claude-plugins-community that validates Claude plugin marketplace repositories. Its RELEASING.md file says that consumers "**must pin to a full commit SHA**, not `@main` or a tag."

The reason is security. A branch or a tag is a mutable ref, a name that can later point to different code. According to RELEASING.md, with a mutable ref anyone who can push to anthropics/claude-plugins-community can run arbitrary code in every consumer's CI. She therefore ends her `uses:` line with a full commit SHA, and she moves to a newer release by changing that SHA.